**The `none` type of `tool_choice`**

The `none` type of the Claude API's `tool_choice` parameter turns tools off for the request that carries it. On Claude models with preserved thinking, it is the way to disable tools for one request, because `tools` is sent exactly as before. Removing tools from `tools`, other than deferred ones, would make the thinking already in the conversation invalid. The setting in the request body is:

```json
{
  "tool_choice": {"type": "none"}
}
```